**Q: If I search Twinkle Hub for an event and get nothing back, I can take it that the event never happened, can't I?**

No, and Twinkle Hub words its empty results to prevent that conclusion. According to its listing in the Claude marketplace, when nothing matches, Twinkle Hub says that the query found nothing within the collected range.

The collected range is the span of dates for which the service actually holds data, and the listing says results carry that date range. An empty result therefore describes Twinkle Hub's holdings for those dates. For example, its Taiwan procurement tenders and awards run from 2015, so finding nothing says nothing about an earlier tender.